A closed stream is not proof that the agent stopped. Once 10 minutes pass without any event, a self-hosted Claude Managed Agents server can shut the session's event stream although the agent's work goes on. An application that follows long tasks should be ready to reconnect. In the Python SDK, simply iterating with `for event in stream` over the stream from `client.beta.sessions.events.stream` won't reopen the connection.